Marta's parser crashes on a perfectly ordinary reply from Claude because it treats every field as a non-empty string. She maintains a logging tool for a logistics company, and it reads responses from the Claude Messages API (`POST /v1/messages`).

Anthropic's example of a successful HTTP 200 response shows why her assumption fails. Of these four top-level fields, one has a string value and three are `null`:

```json
"diagnostics": null,
"stop_details": null,
"stop_reason": "end_turn",
"stop_sequence": null
```

The example reply, generated by `claude-opus-5-5`, has `stop_reason` set to `"end_turn"`, while `stop_sequence`, `stop_details` and `diagnostics` are all present but `null`. Marta should therefore declare those three fields as nullable in her parser, and her tool should not flag a `null` in any of them as a failed request, since the successful example contains exactly that.